**Only the first MCP elicitation answer counts on Amazon Bedrock**

The first answer to an MCP elicitation in a beta Managed Agents session on Amazon Bedrock is the one that takes effect, and later ones are not applied. The status code does not reveal this. As long as the session accepts events, both a duplicate answer and one arriving after the call is over receive a 200. For that reason, a 200 from `POST /anthropic/v1/sessions/{session_id}/events` (Send Events) is no proof that a particular `user.mcp_elicitation_response` was applied.